**Palo Alto Networks integration with the Claude Compliance API**

Palo Alto Networks has an integration with the Claude Compliance API, the Anthropic API through which security and compliance platforms monitor Claude activity. It enables organizations to understand what data is being shared with Claude, detect sensitive content and policy violations, identify threats and anomalous behavior, and guide users toward safer AI usage. The Compliance API supplies conversation content for Claude Enterprise, while Claude Platform customers get activity feed events without prompts or model responses.